ZDR, short for zero data retention, applies to Claude structured outputs with qualified eligibility, and restrictions apply to Covered Models. Your prompts and Claude's outputs are not stored. Only the JSON schema is cached, for up to 24 hours since last use. The same terms cover strict tool use (`strict: true` on tools), which runs through the same grammar pipeline.